The Pipedrive connector is a listing in the Claude marketplace that links Claude directly to Pipedrive's customer relationship management (CRM) system. With it, a user can ask Claude in natural language to find deals, update records and manage activities. The requests run against live CRM data, and the listing says everyday sales tasks can be completed without switching between applications.